Circleback's long-term vision reaches past individual meeting notes to organizational intelligence, with the goal of making Circleback the default source of truth for organizations. Co-founder Ali Haghani explained the philosophy behind this in Anthropic's case study: “What people say in conversations represents the most current reality of what’s happening in an organization—it’s more up-to-date than anything written in documentation.”